**Three-hour podcast, one prompt**

Show notes are the product of a small podcasting tool, and its customers record interviews that run for hours. With the team's first language model, long transcripts had to be chopped up by hand, and lengthy editing chats drifted away from decisions made at the start.

Both symptoms point to the context window, the amount of text that a model can look back on and reference when generating new text. A smaller window might limit a model's ability to handle longer prompts or to stay coherent over an extended conversation. A larger one lets the model process and respond to prompts that are lengthier and more complex. When moving the tool to the Claude API, the team should compare a model's context window size with its longest transcripts and editing sessions.